A Java warehouse inventory service runs on developer laptops and on EC2 instances. Its author wants it to call Claude through AWS and pick up the region from wherever it happens to be running, without a custom lookup class.

In the Java SDK for Claude in Amazon Bedrock (`bedrock-mantle`), the environment is read only when the code calls `BedrockMantleBackend.fromEnv()`. That method uses the default AWS Region provider chain, a sequence of places searched for the region. The chain also checks the AWS config file and EC2 instance metadata, which suits the laptops and the servers respectively.

```java
import com.anthropic.bedrock.backends.BedrockMantleBackend;
import com.anthropic.client.AnthropicClient;
import com.anthropic.client.okhttp.AnthropicOkHttpClient;

void main() {
    AnthropicClient client = AnthropicOkHttpClient.builder()
        .backend(BedrockMantleBackend.fromEnv())
        .build();
}
```

Java is the exception on one point: the other SDKs try `AWS_DEFAULT_REGION` when no region is passed and `AWS_REGION` is unset.